In a Sinatra app that summarizes podcast transcripts, Mei tells failures apart by matching words in error messages with regular expressions. She also wants more than a bare label when a response from Claude ends unexpectedly.

Two consecutive releases of the Anthropic Ruby SDK (anthropic-sdk-ruby) address this. Version 1.26.0 (2026-03-31) added a `.type` field to `APIStatusError` for uniform error identification, so Mei can branch on the rescued error's `.type` instead of parsing its text. Version 1.27.0 (2026-04-01) added structured `stop_details` to message responses, which she can inspect when a response stops.

The two fields live in different places: `.type` belongs to the error object, and `stop_details` belongs to the message response. Upgrading to 1.27.0 gives her both.